**I run lots of Claude Code background sessions on Windows. I assume I have to set `CLAUDE_CODE_ALT_SCREEN_FULL_REPAINT` for those to avoid ghost text?**

You don't. On Windows, Claude Code turns on full repaint by itself for background sessions and for agent view. Full repaint means that the fullscreen renderer, a research preview feature, draws every cell on every frame rather than sending only the changed cells, which prevents stale fragments in terminals that mishandle incremental updates.

The one case on Windows where you need the variable is an interactive fullscreen session that you launch directly. For that, run this in PowerShell:

```powershell
$env:CLAUDE_CODE_ALT_SCREEN_FULL_REPAINT = "1"
claude
```